`GET /v1/files` with no `scope_id` query parameter is the account-wide form of the List operation in the Claude Platform Files API. Its results are all the files uploaded to the account. It does not single out what a Claude Managed Agents session wrote to `/mnt/session/outputs/`. Code that expects one session's outputs should send the filtered form, `GET /v1/files?scope_id=...`, which in the TypeScript SDK looks like this, with the Managed Agents beta included:

```ts
client.beta.files.list({ scope_id, betas: ["managed-agents-2026-04-01"] })
```